`~/.config/zoomus.conf` is a configuration file that the Zoom Video SDK for Linux needs to exist. According to the Zoom plugin's troubleshooting guide, it must contain a `[General]` section with one audio setting:

```
[General]
system.audio.type=default
```

If the file is missing, `sdk->initialize(initParams)` returns error 7 (Invalid_Parameter).